**Q: Writing a runbook for new Slack channels. If step one is "set up the channel via the Claude Tag API," can I skip the step where Claude gets added in Slack?**

Keep that step. Claude Tag is Claude answering mentions in Slack threads, and setting up a channel through the Claude Tag API accomplishes two things: the channel receives an ID in the API, and the settings you send are stored. Claude is not added to the Slack channel by that request. A successful setup response therefore tells you that the configuration exists, not that Claude is present in the channel. The Claude Tag API is in beta and is available only to Claude Enterprise organizations.